**One clone works, the other is refused**

In her team's Slack channel, a mobile developer asks Claude to look at two repositories. It clones a public open-source library, but it can't read the company's private payments repository or download its source archive.

The difference comes from Claude Tag's GitHub proxy, which carries a channel session's GitHub traffic in an Anthropic-hosted environment. It limits GitHub API requests, source archive downloads, and anything in a private repository to the repositories an admin granted to the channel. For a repository the session doesn't have, the proxy refuses them.

Public code is a partial exception: git may still be able to clone a public repository that no admin granted, using no credential. API requests and archive downloads for that ungranted library would still be refused. For the payments repository, she needs an admin to grant it to the channel.